**The agent in my Claude Managed Agents session acts as if my repo and skills aren't there. Quick way to check what was actually attached?**

Look at the **Resources** tab. Open the session in the Console session viewer (sidebar: **Managed Agents** -> **Sessions**, available to Developers and Admins only), press `d` to show the Inspector side panel, and pick Resources. It lists mounted files, repos, and skills under `/workspace/skills`, which tells you whether your repo and skills were present. The tab also shows what the session produced: memory stores appear with their per-session memory changes, and files in `/mnt/session/outputs` are listed too.